**Cutting an agent's network reach down to the hosts it needs**

Suppose a support agent needs to reach one host, your help center, and no others. In the Claude Managed Agents beta, you achieve that on the cloud environment by switching to limited networking and listing just that host as allowed. The field is the environment's `networking.type`, and the value to give it is `limited`. For a self-hosted sandbox, equivalent traffic limits belong in your own firewall instead.